**How each SDK language shows `programs.efs` in list results**

`programs.efs` comes back empty whenever user profiles are listed on Claude Platform, even though it's the field for a customer's Enterprise Frontier Safeguards (EFS) status. The general form is `null`. Python and Rust show `None`, Ruby shows `nil`, and Java shows `Optional.empty()`. That empty value says nothing about whether the customer is `pending`, `active`, or `rejected`. The status is present when a single profile is retrieved with `GET /v1/user_profiles/{id}`, and in C# and Go the field is named `Programs.Efs`.